**Pre-launch checklist: a coding agent with an Opus advisor on Google Cloud**

Run through these items before shipping a coding agent that uses Claude Platform's advisor tool (beta) on Claude Models on Google Cloud (Anthropic managed). The tool lets the agent's executor model, which does the routine work, call on a higher-intelligence advisor model for strategy.

- [ ] **The agent calls the Messages API.** That is the one API with listed advisor availability on this platform, in beta. The Claude Managed Agents form below, set in an agent's `multiagent` block, has no Google Cloud listing:

```
"advisor": {"type": "enabled", "model": ...}
```

- [ ] **The request's `tools` includes an advisor tool** of type `advisor_20260301` with the advisor model. It takes `max_uses`, `max_tokens` and caching options.

- [ ] **The beta header value is exactly `advisor-tool-2026-03-01`.** The advisor tool lists no second required header, and this one is listed only for the Messages API.

- [ ] **The Opus version is on the platform's list.** For the advisor tool on Google Cloud, that means Claude Opus 4.6, Claude Opus 4.7, Claude Opus 4.8, Claude Opus 5, Claude Opus 5.5 or Claude Opus 5.6.

- [ ] **Retention fits the chosen advisor.** The tool is eligible for zero data retention, but Covered Models carry restrictions. Claude Opus 5.6 is one: it needs 30-day data retention unless your organization qualifies to use it with zero data retention, and the request fails otherwise. Switch to Claude Opus 5.5, which is not a Covered Model and can advise the same executors, if you cannot meet the requirement.

- [ ] **The application expects advisor output in the response.** The output arrives in the API response, as an `advisor_tool_result` block, and nothing is stored server-side afterward.